**What runs behind a connector's "Connect" button**

When a remote MCP server offers "Connect" in the "Connectors" menu of Claude for Excel, PowerPoint, Word, or Outlook, users sign in through a flow that the add-in runs in the browser. On deployments through Bedrock, Vertex AI, Foundry, or an LLM gateway, it makes no difference whether the server came from `mcp_servers` or from the Enterprise Admin Console, because the mechanism is identical for both. That mechanism is the authorization-code grant of OAuth 2.0, combined with PKCE.